Up to 500 reusable sessions are allowed per Redshift cluster or workgroup in the Redshift Data API, and none can be closed explicitly. Anthropic's claude-tag-plugins redshift-api reference says a session ends after the idle period given in `SessionKeepAliveSeconds` (maximum 24 hours), or at a hard 24-hour lifetime that kills any query still in progress. Callers sharing a `SessionId` must wait for one statement to finish before sending the next, since only one query runs at once. The error returned for exceeding the 500 limit is `ActiveSessionsExceededException`.